Writing a different machine name into forty config files doesn't appeal to Viktor, who administers the Linux hosts his engineers open from Claude Desktop over SSH. He only needs telemetry to say which host a session used.

`OTEL_RESOURCE_INCLUDE_HOST` fits, since it supplies the `host.name` and `host.id` attributes. He sets it on the remote machine, in the managed settings file that the Desktop SSH session reads, in the same `env` block that turns telemetry on:

```json
{
  "env": {
    "CLAUDE_CODE_ENABLE_TELEMETRY": "1",
    "OTEL_METRICS_EXPORTER": "otlp",
    "OTEL_EXPORTER_OTLP_PROTOCOL": "grpc",
    "OTEL_EXPORTER_OTLP_ENDPOINT": "http://collector.example.com:4317",
    "OTEL_RESOURCE_INCLUDE_HOST": "1"
  }
}
```

The copy of Claude Code that the session runs must be v2.1.326 or later. With this option, `host.name` appears in the resource block only, not on metric datapoints.